**Claude model IDs added to the Ruby SDK in September 2026**

`claude-fable-5-1` and `claude-mythos-5-1` gained support in the Anthropic Ruby SDK (anthropic-sdk-ruby) together, in version 1.68.0, released on 2026-09-01. `claude-opus-5-5` followed in version 1.73.0 on 2026-09-22. `claude-sonnet-5-5` was added six days later, in version 1.74.0 on 2026-09-28. These four model identifiers reached the Ruby library across three separate releases in that month.